**Who can rotate a token or add a certificate**

A tunnel token needs rotating, a certificate needs managing, or an old tunnel needs archiving: each of these Claude Console tasks, along with creating a tunnel in the first place, calls for a person who holds the organization's admin role. When a teammate with the developer role is asked to do one, they can view the tunnel but must hand the change to an admin. This applies to MCP tunnels on Claude Platform, which are in research preview.